**`Supersedes:` and `superseded` in MCP SEPs**

`Supersedes:` is a line in the header of a Model Context Protocol (MCP) Specification Enhancement Proposal (SEP). A SEP carries it when it replaces an earlier SEP. The earlier SEP changes too: its status is set to `superseded`, which means replaced by a newer SEP, and the sponsor sets that status. The header line therefore belongs to the newer document and the status belongs to the older one.